A setting locked for a directory group in Claude for Government can stop reaching one of that group's members even though nobody touched the lock. This happens when a different group becomes the one whose Config settings apply, since each person gets only one group's settings. The switch can follow an edit to group memberships in the identity provider, a new priority order, or removal of a group's last setting. It also occurs when a higher-priority group that the person belongs to gains configuration and displaces the lower-priority one.